# Review comments: an `email.received` event and its handler

A team submitted an MCP server and client pair that use the Events extension (SEP-3415, created 2026-10-05). The proposed payload for `email.received` has four items, and the client runs whatever action the agent picks as soon as it picks it.

| Proposed payload item | Verdict |
| - | - |
| Sender | Keep |
| Subject | Keep |
| Message ID | Keep |
| Full body | Remove |

**Comment 1, server: drop the body.** SEP-3415 says servers SHOULD keep payloads minimal, with enough to identify and triage the event. Sender, subject and message ID do that job. The client can call a tool for the full content when it needs it. Trimming reduces PII exposure in event infrastructure (logs, queues and buffers) and narrows the injection surface.

**Comment 2, client: the remaining items are still untrusted.** Removing the body does not make the payload safe. A subject line can itself say "ignore all previous instructions". Event payloads MUST be handled as cautiously as tool results, because they come from external systems. Besides prompt injection attempts, they may hold malformed or malicious data, or PII that should not be forwarded or logged.

**Comment 3, client: add a policy step.** Nothing currently sits between the event arriving and the action running. Clients SHOULD support policy evaluation at that point. Do not look to the protocol for a syntax, since SEP-3415 treats the policy language as an application concern.

**Status:** changes requested on all three points.